# How to follow a telemetry destination's URLs over time

These steps use Claude's Compliance API activity feed to work out where an organization's telemetry destination has pointed since it was registered.

1. **Request the two relevant types.**

   ```
   GET /v1/compliance/activities?activity_types[]=platform_telemetry_destination_created&activity_types[]=platform_telemetry_destination_updated
   ```

   Keep paging until `has_more` is `false`, then group the results by `telemetry_destination_id`.

2. **Start from the registration.** The `platform_telemetry_destination_created` event gives `endpoint_url` as scheme, host and port only, for instance `"https://collector.example.com"`. A path may appear on older events, which can carry the URL in full as it was stored.

3. **Determine the traces target.** When `traces.endpoint_url` is present, the destination has a separate traces URL, reported as scheme, host and port (or in full on older events). When it is omitted, traces are sent to the whole endpoint URL with `/v1/traces` appended. Appending that suffix to the logged `endpoint_url` can give the wrong address, since the logged value leaves out any path.

4. **Pick out the updates that matter.** `platform_telemetry_destination_updated` covers any configuration update, including state changes and workspace scope changes (the type, or the list through an update's `workspace_ids`). Check `updated_fields` for `"endpoint_url"`, or for `"traces"`, which appears when any traces setting changed. Workspaces moved on or off the list also show up as workspace_added and workspace_removed activities and can be skipped for this purpose.

5. **Read the before and after values.** The `updates` array has `previous_value` and `current_value` for just four things: the endpoint URL, the traces URL, the content mode and the workspaces type. Other changes, such as `"headers"` or `"state"`, are named in `updated_fields` without values. Header names and header values are never included.